A hotel group's counsel, short on time, sends an empty acknowledgment to get past the questions that stand between him and a letter to a contractor. Under the `demand-draft` skill, part of the litigation-legal plugin in Anthropic's claude-for-legal repository, that is not enough. The questions are its pre-draft gate, a checklist of seven items that runs before any drafting: privilege filter, admission risk, accord-and-satisfaction, settlement-communication posture, privilege waiver scan, tone posture and factual accuracy. Claude is told to stop if the user doesn't engage and to proceed only when each item has been engaged. The skill states its view directly: "A blank-acknowledged checklist is worse than no checklist." The failure that it guards against is a letter that waives privilege or constitutes an admission because no one paused to check.